Lucia wants her types regenerated whenever the project's schema file changes. She set up a Claude Code hook on `Edit` and `Write` tool calls, but it misses changes made by her editor or by a build script.

Her hook uses PreToolUse, which runs when Claude calls a tool and matches on the tool's name. A write that doesn't come through a matched tool never triggers it. The event for her goal is FileChanged, which runs a hook when a specific file changes on disk, no matter what wrote it.

The switch has a trade-off. Claude Code runs FileChanged hooks after the change has happened, and they have no decision control, so they cannot block the write. That suits regenerating types. Denying one of Claude's tool calls before it is processed remains a job for PreToolUse.